On a property firm's site, the embedded Zoom video has to fit beside a floor plan, and the front-end developer needs control over its size and whether it can be moved. In Zoom Meeting SDK Web Component View this lives in `customize.video`, passed to `client.init()`. It takes `isResizable`, a `viewSizes` object with a `width` and `height` for the `default` and `ribbon` views, and a `popper` object with `disableDraggable`. The sample from the Zoom plugin's Component View skill looks like this:

```javascript
customize: {
  video: {
    isResizable: true,
    viewSizes: {
      default: { width: 1000, height: 600 },
      ribbon: { width: 300, height: 700 }
    },
    popper: { disableDraggable: false }
  }
}
```

The developer replaces those sample dimensions with numbers that suit the floor plan layout.